**Q: Where's the best spot in the prompt to ask Claude's advisor tool for shorter advice?**

Put it in the user message. Among the placements Anthropic tested for the advisor tool (beta on the Claude API, type `advisor_20260301`), a line in the user message was the most effective at trimming what the advisor model returns to the executor model:

```text
(Advisor: please keep your guidance under 80 words. I need a focused starting point, not a comprehensive plan.)
```

The line names the advisor and talks to it directly, which matters because the advisor reads your messages as quoted context about the executor's task. An agent framework can prefix this line once and keep it there. Treat the word count as a request, since the advisor can go over it.